**When Anthropic's legal brief-drafting skill writes an argument section, does it open with the facts or the law?**

Usually the law. The `brief-section-drafter` skill, part of the litigation-legal plugin in Anthropic's claude-for-legal repository, gives Claude this instruction for argument sections: "Lead with the rule, not the facts (usually — house style may differ)". The default is for the governing legal rule to come first, with the facts following it.

The qualifier matters. The skill drafts in house style, meaning the user's own format, tone and citation conventions, which it loads from the plugin's configuration file. It acknowledges that a particular house style may order an argument section differently.